**Plugin updates with the auto-updater off, and agent info for hooks**

A Claude Code user who has disabled the main auto-updater can still let plugins update automatically; since version 2.1.2, the environment variable for this is `FORCE_AUTOUPDATE_PLUGINS`. A SessionStart hook that needs the agent type can read it from its input when `--agent` is specified, in `agent_type`, another 2.1.2 addition. For SDK users, ^4.0.0 became the minimum zod peer dependency in that release.